Legacy ZDR (Zero Data Retention) calls for extra approval in two situations. To use a Claude model that requires data retention from a Legacy ZDR workspace, the organization must be authorized by Anthropic to use that model under Legacy ZDR. Without the authorization, requests to the model fail. To use the Cyber Verification Program with Legacy ZDR, the organization needs a data retention exemption that covers the program.